**A runbook variable that comes back blank**

The on-call notes for a grocery-delivery support agent contain a pasted Deployment name, and the commands built on it no longer find anything. A developer wants the notes to discover the name rather than store it.

With self-hosted Claude Managed Agents on Kubernetes, the server Deployment sits in the `cma-server` namespace and carries the label `anthropic.com/role=server`, so a label query can return the name:

```bash
server=$(kubectl -n cma-server get deployment -l anthropic.com/role=server -o jsonpath='{.items[*].metadata.name}')
echo "$server"
```

The `echo` line is the check. When it prints nothing, confirm that `kubectl` points to the right cluster before going further. When it prints a name, stay in that terminal, because commands such as `kubectl -n cma-server logs job/$server-migrate` depend on the `$server` variable.